A container for a Python Claude Agent SDK agent needs more than Python, since the SDK drives the Claude Code CLI behind the scenes and that CLI has to be present. Anthropic's Claude Cookbook recipe "Hosting your agent", dated May 22, 2026, handles this when it builds the image for its research agent. Starting from `python:3.11-slim`, it pulls in Node.js 20 through NodeSource and fixes the CLI at one exact version rather than leaving it open:

```bash
npm install -g @anthropic-ai/claude-code@2.1.140
```

The resulting image is tagged `research-agent`.